**Worked example: one pull request under Claude Approvals**

Priya opens a GitHub pull request in a repository that uses Claude Approvals. Her routine is to read the title of the **Claude Approvals** check, do what it asks, and read it again.

The first title is **Held by Code Review's findings**. Code Review has posted findings on her pull request. If the policy's `findings` list named her, she could resolve the findings' threads, and she would still need to push a fix if the check stayed held. The list doesn't name her, so she fixes the findings and pushes.

The check remains held. A failed Code Review from an earlier commit can do this even after a fix is pushed. Priya sees that no new review has started. She has write access, which the command requires, so she posts a new comment with only this content:

```
@claude review
```

After the new review, the title reads **Waiting on human review from any person (1/2)**. The policy asks for two approvals and one is counted so far. Nobody has reviewed the change yet, and the one is Priya herself, since the author usually counts as one. She asks Tomás, who has write access, to approve. Had the title named specific people or a team without the words "any person", the numbers would have counted only those people's approvals.

Tomás approves, Approvals evaluates again, and the check passes. Priya merges as her repository's GitHub rules allow. In a repository whose policy allows it, Claude can also post an approving review.